A regulatory affairs specialist at a small device company has heard that Anthropic publishes a tool for drafting trial protocols. Before trying it, she wants to read the document outline for herself and see what format it follows.

She finds it in Anthropic's GitHub repository anthropics/healthcare. The healthcare plugin there contains clinical-trial-protocol, a Claude Code skill that generates clinical trial protocols for medical devices or drugs. The skill includes a clinical trial protocol template as an asset, stored at this path:

```
plugins/healthcare/skills/clinical-trial-protocol/assets/FDA-Clinical-Protocol-Template.md
```

The template is a Markdown file, so she can open it and read it directly. The skill's README lists clinical researchers, regulatory affairs professionals and protocol writers as its target users. It also warns that generated protocols are preliminary and do not constitute official FDA or IRB determination or approval.